Predicting a protein's structure calls for AlphaFold, searching for similar sequences calls for BLAST, and predicting drug properties calls for ADMET-AI. Chemical informatics utilities are provided by ChemTools, while separate visualization tools display molecules and data. Claude gets these models and workflow tools in the Claude Desktop App from the ToolUniverse desktop extension, an integration platform that leaves ownership of the listed services with their original owners.